**Keeping a `response.md` file from being deleted by Claude Code**

A saved file like `response.md` that sits in Claude Code's temp directory will not last forever on v2.1.361 and newer. After it passes the age set in `cleanupPeriodDays`, Claude Code removes it. To hold on to the file, relocate it outside the temp directory before then. This rule covers the files that were put there by the `/copy` command.